Adding a user or service account to a specific Claude Platform workspace doesn't confine them to it. Files API files that must remain apart from others therefore need a workspace of their own, reached only through keys scoped to it. The shared space to keep them out of is the Default Workspace, which every service account and every user with an API-enabled organization role can use.